The finance lead of a small wedding-planning marketplace also codes on weekends. Signed in as himself, he can view the vendor-matching agent's settings, but his attempt to change them is refused.

His billing role is the cause. With the Anthropic Terraform provider, a login acts with the role of the person who signed in. On the Claude API, creating, changing or destroying Claude Managed Agents agents, deployments, vaults, vault credentials or environments takes at least a developer role. A lower role, such as billing or user, lets him read those resources, while the API refuses the changes.

The developer role can be held in either of two places: the organization, or the workspace that the login acts in. In that workspace, Workspace Limited Developer also counts. The login must keep its default scopes too, because `--scope org:admin` replaces them.